Leaving `client_assertion_type` and `client_assertion` out of a request to `https://auth.claude.com/v1/oauth/par` is correct when the app has no client assertion to send because it is a public client. That endpoint receives pushed authorization requests, which send sign-in values directly to `auth.claude.com` in return for a `request_uri`. In the Sign in with Claude beta, a public client can make this request and drops that pair of fields.